**Reconstructing what happened to an old job**

A support team administrator is asked two questions about a ticket-classification job that was sent to Claude in bulk: did someone try to stop it, and why can nobody get its output? She has been searching chat history for clues.

The `MessageBatch` object of the Claude API's Message Batches API has a field for each question. `cancel_initiated_at` gives the time at which cancellation was initiated for the batch, and it is specified only if cancellation was initiated. `archived_at` gives the time at which the batch was archived and its results became unavailable. Each field is an RFC 3339 datetime string or null. A timestamp in the first tells her when the stop began, and a timestamp in the second tells her from when the results could no longer be obtained.